If a colleague has shared a skill or plugin with you directly in Claude, searching the directory won't turn it up, because directly shared items aren't shown there. Check your skills list, where such items arrive without passing through the directory. For a plugin from a colleague, open Customize > Plugins and look under "Shared with you."